The same quilting-pattern agent survives long conversations in a company's Kubernetes cluster but loses them on a Docker Compose test machine. Both run self-hosted Claude Managed Agents with default settings.

The deployments start from different memory limits, and by default the memory limit determines the event read limit, the most bytes of one thread's events that the server reads into memory. The Compose `cma-server` container has no memory limit, which gives a read limit of 512 MiB. The Kubernetes server chart sets `server.resources.limits.memory` to 6 GiB, which gives 1 GiB.

On Compose, the developer gives the `cma-server` service a memory limit of 6 GiB or more in `docker-compose.yml`, then recreates the container once sessions are idle and their sandboxes have stopped. On Kubernetes, going higher means raising `server.resources.limits.memory`, raising `server.goMemLimit` too if it is set, and applying the change to the servers.